**Is a tunnel an authentication method for my MCP server, or only a network path? I'm fairly new to this.**

As far as your server's login goes, it is only the path. An MCP tunnel on Claude Platform (research preview) delivers encrypted traffic to a Model Context Protocol server in your private network, but it presents no credentials to that server. This holds for Claude Managed Agents and for the Messages API alike. If the server demands OAuth or a bearer token, that requirement stands independently of the tunnel, and you supply the credential as you would for any other MCP server. In a Messages API request using the MCP connector, the `mcp_servers` option for it is `authorization_token`.